**Snakemake in the Claude Science Mac sandbox**

Snakemake can fail with `Operation not permitted` in Claude Science (beta) when code runs with **Run directly on this Mac** or remote control. In those modes a sandbox blocks some file names that Mac apps use. Two fixes apply. Use a project folder whose name doesn't end in `.app`. If the workflow has a `resources` folder, also change this setting:

```
shadow: "shallow"
```

to this one:

```
shadow: "full"
```